**Steering a Claude response from the messages list**

To influence what older Claude 3 models returned through the Claude API, a developer could supply content at a specific spot in the request. Simulating a general conversation of user and assistant messages was not the same mechanism. According to the Claude Cookbook's retrieval augmented generation guide of July 2, 2024, the technique worked by putting the content in the final slot of the messages list and giving that entry the `assistant` role, with both conditions required.